A travel-itinerary app reaches Claude through a gateway that adjusts each request according to the model name. After switching to Claude Sonnet 5.6 (`claude-sonnet-5-6`), the developer notices two symptoms: the editor offers no predefined name for the model in the SDK, and requests fail on settings that the app's own code never wrote.

Each symptom points to an outdated component. The SDK's model constant for Claude Sonnet 5.6 arrives with the latest version of the SDK, so updating the package supplies it.

The gateway is the likely origin of the unexpected settings. A framework or gateway that adapts requests by model ID needs a release that recognizes the new ID; otherwise it might send settings that Claude Sonnet 5.6 rejects. Sampling parameters (`temperature`, `top_p`, `top_k`) and thinking budgets are examples of settings that can return a 400 error on this model.